**The `@doc_name` mention syntax**

`@doc_name` is the document "mention" syntax of the Model Context Protocol (MCP) chatbot project in the Claude Academy course "Claude with Amazon Bedrock". A user writes `@` followed by a document's name to mention it in a prompt. Typing `@` brings up a list of the available documents, such as `deposition.md`, `design.md`, `financials.md`, `outlook.md`, `plan.md` and `spec.md`, with each entry labeled "Resource".

```
@doc_name
```